**What status 1 means in a thinking-history build check**

Status 1 carries two different meanings in an automated check for history edits that invalidate thinking blocks on Claude API preserved-thinking models such as Claude Fable 5.2. From the Python replay script `drop_block_probe.py` it marks an inconclusive conversation, while 2 marks at least one broken conversation and 0 marks none. From the Python diff script `prefix_diff.py` it marks a mismatch or a chain break. Since the probe's codes are not ranked by severity, the CI rule is to treat every non-zero exit as the signal.